An engineering team may need usage numbers from Claude Platform on AWS while a finance team needs cost numbers, and AWS IAM can serve each separately. The Usage and Cost Analytics API offers `GET /v1/organizations/analytics/usage` and `GET /v1/organizations/analytics/cost`, both recorded by CloudTrail as Data events, and the two routes do not share a permission. The engineering role is given `ListAccountUsage` for the first route, and the finance role is given `ListAccountCost` for the second.